It is late morning, and a financial planner has a client review scheduled after lunch. Once it ends, she will owe the client a summary message and will need to log the conversation in her CRM, the firm's customer relationship management system.

The Financial Advisors plugin on the Claude marketplace has a use for each side of that meeting. Pre-Meeting Prep readies the advisor for a scheduled review, and the listing illustrates it with a sample client name: "Prep me for my 2pm review with the Nguyen family".

Post-Meeting Follow-Up handles what comes afterward. Its example prompt, again with a sample name, asks for two drafts at once: "Draft the recap email and CRM notes from today's meeting with Sarah Chen".

The planner would phrase her own requests to Financial Advisors the same way, substituting her client's name and her meeting time.